Since Monday, Daniel's customer support team has been working through a refund problem with Claude in one long thread. On Wednesday their admin connected Jira and Confluence to Claude Tag. Daniel's plan was to copy the whole discussion into a fresh thread so that Claude could use the related tickets.

He doesn't have to. In Claude Tag, threads behave in two ways after the **Jira & Confluence** connector is added. A thread started afterward picks up the connector on its own, with no extra step. In a thread that already existed, someone has to ask Claude to use the service by name.

Daniel stays in the Monday thread and writes a message that says "Jira" outright, asking Claude to use Jira to read the refund ticket. This applies in channels where the connector is on.